**Two kinds of claude.ai project in one Compliance API list**

A Claude Enterprise organization that lists projects through the Compliance API gets a single result set with one set of fields, even though two kinds of project can appear in it. Some are bundles of chats, known as classic projects. Others consist of a single continuing conversation where Claude coordinates related work and opens one thread per task. That second kind belongs to what is called the new projects experience.